`model` is a nested, read-only attribute on each entry in `items` of the `anthropic_beta_bedrock_agents` data source, which belongs to the Anthropic Terraform provider (public beta). It gives the model that the agent uses. A list returns only the model's `id`, a string, so `id` is the single field in the nested schema for `items.model`.

```hcl
data "anthropic_beta_bedrock_agents" "all" {}

output "agent_models" {
  value = data.anthropic_beta_bedrock_agents.all.items[*].model.id
}
```